**Empty list versus `404` in a Claude Tag lookup by Slack ID**

An empty list means that Claude Tag has no settings record under the Slack IDs you supplied, although a channel shared across an entire Enterprise Grid may be filed under the Grid's ID. A `404` concerns the workspace: your organization doesn't own it, or it belongs to a Grid and hasn't been set up. A single item confirms setup. These outcomes apply in the beta Claude Tag API (Claude Enterprise only) when every Slack ID filter is passed to List Slack Channels or List Slack Workspaces.